`kubeDnsUpstreamIP`, part of the `gke` setting in the `cma-sandboxes` Helm chart for Claude Managed Agents (beta), takes the address printed by the first command below. It applies to kube-dns clusters that run NodeLocal DNSCache, which the second command confirms when its output includes `node-local-dns` pods.

```bash
kubectl -n kube-system get svc kube-dns-upstream -o jsonpath='{.spec.clusterIP}'
kubectl -n kube-system get pods
```

To learn which provider a Standard GKE cluster uses, read the **DNS provider** field on the cluster's page in the Google Cloud console.